Customers of an insurance startup close the support window when a complete answer takes too long, and Olumide, the backend developer, needs a tested starting point. The Claude Cookbook on latency optimization for the Claude API (November 2, 2026) ranked chat agent settings by p50 time to last token, the median time until the whole final response is delivered. Its pick was Opus 5.5 at low effort with fast mode, which speeds up output, plus two agent loop changes: prefetch, which saves the agent's first lookup, and bigger pages. On the cookbook's eval that combination finished in 2.3 seconds at p50, scored 96.9% against a 95% bar, and cost about $0.056 per task. Latency changes with service conditions, so these results may not replicate from run to run. Olumide can try the configuration and measure it on his own tasks.